An administrator looking for the Design or Slides settings in Claude for Government finds both in the same place on the **Config** page. Release 2026.11.24.1 brought them together under **Product availability**, in a group that was new in that release and is named **Artifact types**.